A known quirk affects the OAuth server at a wedding-planning marketplace: every token response reports the same fixed, short lifetime, whatever expiry is written inside the token. The vendor-matching agents use these tokens for the company's model proxy, and the identity team says the time inside the token is the true one.

A self-hosted Claude Managed Agents server with `inference.provider: gateway` and the `oauth_exchange` credential supplier reads a token's lifetime according to `inference.credentials.exchange.expiry` (`CMA_INFERENCE__CREDENTIALS__EXCHANGE__EXPIRY`). The default, `expires_in`, does not rely on the response field alone. It compares the response's `expires_in` with the token's `exp` claim and takes the earlier one, so the marketplace's short fixed number would win. The other value, `jwt_exp`, uses the `exp` claim and nothing else.

```yaml
inference:
  credentials:
    supplier: oauth_exchange
    exchange:
      expiry: jwt_exp
```

This block sits beside the exchange's required `token_url` and `grant_type`.